The `me` keyword in Zoom REST API paths follows different rules for the two OAuth app types. User OAuth apps use it, in this form:

```
users/me/...
```

Server-to-Server OAuth apps should not use `me` and should supply a real userId or email where one is required. According to the Token + Scope Playbook in the partner-built Zoom plugin for Claude, breaking these rules is often the reason for `1001 user does not exist` or "invalid access token" on `users/{id}` calls.